A training coordinator runs workshops hosted by users in one of her organization's Zoom sub accounts. She wants to sign up a whole class at once, prepare audience questions ahead of time, and adjust the feedback form.

All three tasks fall under `meeting:master`, the classic OAuth scope (permission) for viewing and managing a sub account's user meetings. The Zoom plugin for Claude in anthropics/knowledge-work-plugins lists these APIs for it:

- Registrants: add, get, list, delete, update status, batch registration, and list and update registration questions.
- Polls: create, get, list, update, delete and batch creation.
- Surveys: get, update and delete.

Her developer uses Perform batch registration for the class, Perform batch poll creation for the questions, and Update a meeting survey for the form. The scope's list contains no API for creating a survey.